**Q: I assumed a Python Agent SDK container only needed Python. What's the cookbook's `research-agent` image actually built on?**

It contains more than Python. The `research-agent` image in the Claude Cookbook's "Hosting your agent" notebook (May 22, 2026), which hosts a Claude Agent SDK research agent, starts from `python:3.11-slim` and uses `/app` as its working directory. It also adds Node.js through the NodeSource `setup_20.x` script and installs Claude Code globally, pinned to version 2.1.140:

```dockerfile
FROM python:3.11-slim
RUN apt-get update \
 && apt-get install -y --no-install-recommends curl ca-certificates \
 && curl -fsSL https://deb.nodesource.com/setup_20.x | bash - \
 && apt-get install -y --no-install-recommends nodejs \
 && npm install -g @anthropic-ai/claude-code@2.1.140 \
 && apt-get purge -y curl \
 && apt-get autoremove -y \
 && rm -rf /var/lib/apt/lists/*
WORKDIR /app
```

Notice that `curl` is purged once Node.js and Claude Code are installed.